System prompts, raw file bytes and raw image bytes stay out of view when a Claude Enterprise organization's AI security server evaluates a prompt or a tool call. A developer writing that server can count on message text, tool calls, tool results and extracted attachment text instead. Receiving a complete file is possible only through the beta file checks, after an Owner enables **Send file content**; otherwise the server sees metadata and sensitivity labels. Inference hooks deliver these as prompt, tool call and file frames.